**To halt an agent on our self-hosted Managed Agents server, do I need to loop over its sessions and interrupt them one by one?**

That loop isn't needed. Self-hosted Claude Managed Agents gained agent pausing on December 9, 2026. A single pause request does two things: it interrupts the agent's running sessions, and it refuses new work for that agent. The refusal lasts until you unpause the agent.

One limit deserves attention. Some work can continue during a pause, so a paused agent isn't guaranteed to be completely idle. If your next step depends on all activity having ended, don't take the pause alone as proof of that.